CMEK (customer-managed encryption keys) on Claude Platform on AWS depends on three things being true of the organization before a key is attached. The CMEK feature itself has to be turned on, the Compliance API has to be on, and Anthropic has to have approved the organization for Access Transparency. The last two carry a specific consequence: if they aren't in place, Anthropic can refuse to attach your AWS KMS key to the workspace.